To find out why a TypeScript wine-pairing assistant keeps calling the wrong lookup, a developer has sprinkled print statements around every request. There is a quicker way to see the traffic between the app and Claude.

The Anthropic Python, TypeScript, and Java SDKs read the `ANTHROPIC_LOG` environment variable. Setting it turns on the SDK's own logging, which includes request and response detail, useful when debugging the tool runner (beta) that loops over tool calls:

```bash
export ANTHROPIC_LOG=info
```

For more verbose output:

```bash
export ANTHROPIC_LOG=debug
```

The variable does nothing in Go, Ruby, C#, or PHP, because those SDKs don't read it.

It also won't reveal why a TypeScript or Java tool threw an exception. Only the Python SDK logs a failed tool; in other languages, catch and log the exception inside the tool function before returning or rethrowing it.